Late one evening, a hobbyist named Darius let an agent produce a large patch for Model Context Protocol (MCP) tooling. It seems to work, but he could not explain half of it if someone asked. He figures that adding a line about AI use will keep the pull request safe.

Disclosure covers only one of two risks. Under the MCP AI Contribution Policy, the project reserves the right to close a submission that appears not to follow the disclosure policy. It reserves the same right when the author does not clearly understand the changes being proposed. Darius's patch could be closed on the second ground even with an honest note attached. Before submitting, he should study the patch until he personally understands what it does, and then disclose the AI assistance and its extent.